**Claude's chat input and MCP Apps**

Claude's chat input is where an MCP App (an interactive interface shown inside a Claude conversation) should send the interactions it isn't meant to handle itself. These are text entry and freeform input; follow-up questions or requests for clarification; requests to modify, refine, or redo something; navigation to different contexts or topics; and anything that benefits from Claude's interpretation. A developer designing the app's UI pushes these to chat instead of building controls for them inside the app.